The jurisdiction guardrail for civil mode in the `/claim-chart` skill of Anthropic's claude-for-legal repository treats the skill's list of elements for a cause of action as a baseline only. It tells Claude always to confirm the controlling pattern instruction, such as CACI, NYPJI or a federal circuit pattern charge, or the controlling statute. Claude is also told to state that authority on the chart's `_elements` sheet.